**Q: Do monday.com's hiring agents take people out of the process entirely? That's my impression.**

That impression is mistaken. One of the four HR agents that monday.com mapped, the Hiring Coordinator, keeps all stakeholders updated throughout the process so that there is always a human in the loop. An August 2026 claude.com article lists the team under "From job post to hire." The Resume Screener scores applications, surfaces top candidates, and sends rejections. The Interview Scheduler handles all scheduling and confirmations. The Feedback Manager collects structured interviewer feedback automatically.